**Decision Guide: Where `/start` Sends a Zoom Request**

The `start` skill of the Zoom plugin for Claude (`partner-built/zoom-plugin` in the GitHub repository anthropics/knowledge-work-plugins) contains a routing table. Each row matches something a user wants to do with another skill in the plugin that handles it. There are six destinations.

1. **Is the project new, with the right Zoom surface still to be chosen?** The route is `plan-zoom-product`.
2. **Is the task about OAuth, tokens, scopes or app credentials?** Setting those up belongs to `setup-zoom-oauth`.
3. **Does the user want to embed or customize a Zoom meeting flow?** That request goes to `build-zoom-meeting-app`.
4. **Is the thing being built a bot, a recorder or a real-time meeting processor?** All three lead to `build-zoom-bot`.
5. **Does the user want Zoom-hosted MCP for AI workflows?** The destination is `setup-zoom-mcp`.
6. **Is an integration broken?** Debugging is handled by `debug-zoom`.

Two of the skill's operating rules govern how the choice is delivered. The first is "Prefer one clear recommendation over a product catalog dump." A user with a new project should therefore get a single direction, not a list of everything Zoom offers. The second is "Ask a short clarifier only when the route is genuinely ambiguous." A request that plainly fits one row, such as setting up app credentials, calls for no clarifying question under this rule. When a request could honestly belong to more than one row, the skill allows Claude a question and asks that it be short.